`traces.enabled` is a Boolean on `anthropic_beta_telemetry_destination`, the OpenTelemetry destination resource of the Anthropic Terraform provider, that sets whether the destination receives traces. It defaults to true on create and cannot be null. If you remove `enabled` from the Terraform configuration, the destination keeps its current value, so traces that were turned off stay off until you set `enabled = true` explicitly.

```terraform
traces = { enabled = false }
```